To estimate prompt size, the author of a museum-catalog research agent copies the conversation, deletes old tool results by hand in a Python helper, and measures what is left. The helper only approximates what the server will clear.

The Claude API's token counting endpoint supports context management directly, so it can preview how many tokens a prompt will use after context editing is applied. Context editing is in beta, so the call goes through `client.beta.messages.count_tokens` with the beta name and the same `edits` planned for the real request:

```python
response = client.beta.messages.count_tokens(
    model="claude-opus-5-6",
    messages=[{"role": "user", "content": "Continue our conversation..."}],
    betas=["context-management-2025-06-27"],
    context_management={
        "edits": [
            {
                "type": "clear_tool_uses_20250919",
                "trigger": {"type": "input_tokens", "value": 30000},
                "keep": {"type": "tool_uses", "value": 5},
            }
        ]
    },
)
```

Here `clear_tool_uses_20250919` is tool result clearing. With the agent's real history in `messages`, `response.input_tokens` gives the size after clearing.